Free API credits, the highest tier of publicly available rate limits, and invitations to exclusive founder events and workshops are offered by Anthropic to a specific group of companies. The group is startups working with Anthropic's venture capital (VC) partners. These benefits make up the Anthropic Startups Program, which Anthropic's Founder's Playbook lists under startup support and opportunities.